Marcus is writing an internal cleanup script in a hurry. His team's spreadsheet lists each place their Claude API trace data goes, with a friendly label like "staging collector" in one column and a code beginning with `tdst_` in another. He isn't sure which value belongs in the removal request.

The Claude API's Delete a Telemetry Destination endpoint, part of the beta organization endpoints, takes exactly one path parameter: `destination_id`. It is a string holding the destination's ID, which has the form `tdst_...`. So Marcus uses the `tdst_` column and places the value at the end of the path:

```
DELETE /v1/organizations/telemetry_destinations/{destination_id}
```

A wrong ID could remove a destination he meant to keep, and a deleted destination can't be restored, so his script should confirm the value first.